**My plan is a separate Anthropic organization for each of our product lines so their Claude API usage doesn't get tangled together. Is there a lighter way?**

Workspaces do this job within a single Claude Platform organization. A workspace organizes API usage for one project, environment, or team, while billing and administration stay centralized. You could create one for your search product, one for your support assistant, and so on.

Room is unlikely to be a problem for a handful of product lines. An organization can have up to 1,000 workspaces by default. Two kinds are excluded from that count: archived workspaces and the default workspace that every organization has.